**Q: My bank rec is off by a few dollars and I can't find why. A colleague told me that Anthropic's finance plugin wouldn't let even a tiny gap like that slide through unaddressed. True?**

Your colleague is right. In the example escalation table of the reconciliation skill in Anthropic's finance plugin, the threshold for an unreconciled difference is "Any amount", and the stated outcome is "Cannot close — must resolve or document". The example sets no minimum below which the difference is ignored. You have two routes before closing: resolve the difference or document it. The table as a whole is illustrative, to be adapted to an organization's materiality level and risk appetite, and the skill says qualified financial professionals should review all reconciliations before sign-off.